**Q: I've been treating any non-error response to a tool call as "done." On MCP 2026-07-28 I got a result back but the booking never happened. How do I tell whether the call really finished?**

Check `resultType`. In Model Context Protocol (MCP) version 2026-07-28, a result with `"resultType": "input_required"` is an `InputRequiredResult`. It means the client must provide additional input before the server can complete the request, so your client has to gather that input and retry the call.

A `resultType` of `"complete"` indicates that the request completed successfully, as on this final `CallToolResult` (`_meta` omitted):

```json
{
  "resultType": "complete",
  "content": [
    {
      "type": "text",
      "text": "Booked flights EX101 and EX102 and a sea view room at the beachfront hotel."
    }
  ]
}
```